**The event handling test for a Zoom webhook server**

The event handling test in the partner-built Zoom plugin's webhook example builds a signature in the shell and then POSTs a `meeting.started` event to `/webhook`. The signed message has the form `v0:${TIMESTAMP}:{JSON body}`, and the signature is `v0=` followed by its HMAC-SHA256 hash in hex:

```bash
TIMESTAMP=$(date +%s)
MESSAGE="v0:${TIMESTAMP}:{\"event\":\"meeting.started\",\"payload\":{\"object\":{\"id\":\"123\",\"topic\":\"Test\"}}}"
SIGNATURE="v0=$(echo -n "$MESSAGE" | openssl dgst -sha256 -hmac "YOUR_SECRET" -binary | xxd -p)"
```

curl then sends the event with the `x-zm-signature` and `x-zm-request-timestamp` headers. As written, the signed message uses the topic `Test` while the posted body uses `Test Meeting`.